**Onboarding conversation: a new engineer asks about the Google-managed deployment**

Priya joined a team that calls Claude through Claude Models on Google Cloud (Google managed). She asked Tom why the logs showed reasoning in the middle of a tool loop.

"That's interleaved thinking," Tom said. "Our agent runs on Claude Sonnet 5, which can reason about a tool result before its next call. In the Messages API it's part of adaptive thinking and on by default."

She wanted to know which other models had it on their platform. Tom went through those with Available status by family. "For Opus, there's Claude Opus 5.6, Claude Opus 5.5, Claude Opus 5, Claude Opus 4.8, Claude Opus 4.7 and Claude Opus 4.6. For Sonnet, Claude Sonnet 5.6, Claude Sonnet 5.5, Claude Sonnet 5 and Claude Sonnet 4.6. Claude Haiku 5.5 is there too. Then come Claude Fable 5.2, Claude Fable 5.1 and Claude Fable 5, plus Claude Mythos 5.2, Claude Mythos 5.1 and Claude Mythos 5."

"I read that Managed Agents always has it on," Priya said. "Could we use that here?"

"Managed Agents isn't listed for it on our platform. For Google-managed Google Cloud, the Messages API is the one API shown as supporting interleaved thinking. That also holds for Microsoft Foundry, whether it's hosted on Anthropic or hosted on Azure."

Her last question concerned the feature's data handling status. Tom answered that interleaved thinking is eligible for HIPAA readiness, and that the applicable endpoint is `/v1/messages`. It is also eligible for zero data retention, he added, although restrictions apply to Covered Models.